**"Security first: protecting your codebase"**

"Security first: protecting your codebase" is Chapter 06 of Anthropic's guide "Scaling agentic coding across your organization". The chapter argues that security considerations are not optional for organizations adopting agentic coding tools such as Claude Code, and it calls them foundational to successful adoption. It draws a contrast with traditional development, where security reviews happen at the end. Agentic tools, the chapter says, require security-by-design thinking from day one.